**Who approves tool calls once classifier review has stopped**

In the Claude Agent SDK's `auto` permission mode, a classifier model allows or blocks the actions it reviews. Changing the session to a model that auto mode doesn't support puts it in `default` mode, from Claude Code v2.1.299 onward. After that, a tool call requiring approval with no allow rule covering it is handed to the application's own code for a decision, through the `canUseTool` callback.